**The `overrides` field of `modelPricing`**

`overrides` is the per-model rate table inside Claude Code's managed `modelPricing` setting, which requires v2.1.242 or later. Each key is a model ID, and each value is a rate object with `input`, `output`, `cacheRead`, `cacheWrite5m`, and `cacheWrite1h`. Rates are written in USD per million tokens and may run from 0 to 10000. Versions before v2.1.334 require the legacy `cacheWrite` rate. The numbers below are examples, not list prices.

```json
{
  "modelPricing": {
    "overrides": {
      "claude-sonnet-4-6": {
        "input": 2.4,
        "output": 12,
        "cacheRead": 0.24,
        "cacheWrite5m": 3,
        "cacheWrite1h": 3
      }
    }
  }
}
```